A hospital informatics engineer has notes scattered everywhere: some pasted into chat, some as PDFs, some behind a database query. He wants to know whether he must convert them all to one format himself.

The clinical-note-extract skill in Anthropic's anthropics/healthcare repository (healthcare plugin) accepts pasted text, file paths, a directory, PDFs, a FHIR connector or a database query. It tells Claude to resolve each note to plain text with whatever tools it has and then call the saved workflow with one `{id, text}` per note:

```
Workflow({
  scriptPath: "<this skill dir>/workflows/extract-batch.js",
  args: {
    notes:  [{id, text}, ...],     // one or many
    schema: <the schema from step 1>,
    rules:  <Read references/rules.md verbatim>
  }
})
```

The `schema` is the field list agreed with the user, and `rules` is the verbatim content of `references/rules.md`. This input contract is the only strict piece, while the route to plain text is left open.